**My monitoring counts any null from Claude API cache diagnostics as "cache healthy." Is that safe?**

No, because there are two different nulls and neither proves a hit. Cache diagnostics is the opt-in server-side comparison of consecutive requests, available on some platforms. When the response has `diagnostics: null`, the two requests matched up to the last cache breakpoint. That rules out a divergence, but it doesn't say the cache was read. When the response instead holds this object:

```json
{"cache_miss_reason": null}
```

the comparison wasn't ready yet, and you should look again on the following turn. To confirm real hits, have your monitoring watch `usage.cache_read_input_tokens`, since the `usage` fields are the ground truth for whether caching works.